**Event came back with no `processed_at`**

*My code treats `processed_at` as always present on Managed Agents events from Amazon Bedrock, and it crashed on a message I had just sent. Is the response malformed?*

No, the field is optional on those events. In sessions on Amazon Bedrock, which you read with the beta List Events endpoint, `processed_at` is left out for as long as the event is still queued. That applies to `user.message`, `user.interrupt`, `user.tool_confirmation` and `user.custom_tool_result` events.

Once processing happens, the field holds a date-time string. On a `user.message` it marks when the agent finished processing the message; on the other three it marks when the interrupt, confirmation or result was processed. Have your code check that the field exists before parsing it.